**The `agentId` text in Agent tool results (Claude Agent SDK)**

`agentId: <id>` is text that the Claude Agent SDK includes in a text block of the Agent tool result once a subagent completes. The Agent tool is how Claude invokes subagents, and this ID is what you supply later to resume the same subagent. One exception applies: the built-in `Explore` and `Plan` agents can omit the ID from that text. When resuming matters, run a custom agent or the built-in `general-purpose` agent.